**How Claude Code finds its way around code without an index**

*Q: New here, so sorry if this is basic. If Claude Code has no index of my project, what is it actually working with?*

Two things: a system prompt, meaning the standing instructions Claude Code operates under, and a series of tools. Claude Code calls those tools on command to navigate your codebase, which takes the place of a full index. One of them is a search tool for looking through the code, and Claude Code can also read files when it needs their contents. No vector database holding information about your project is involved, so the context Claude Code works from is gathered as the task calls for it.